Under the SemVer (Semantic Versioning) policy of the Anthropic C# SDK, expected impact is one ground for shipping a breaking change without a major release. If a backward-incompatible change isn't expected to impact the vast majority of users in practice, it may appear in a minor version of the `Anthropic` NuGet package. The test concerns users as a whole, so an individual application that calls the Claude API through the SDK could still be among the few that such a change affects.